A marketplace operator reviews thousands of seller disputes and wants the lowest possible price per case. His plan splits the work among small models, boils the policy manual down to a rule list, and lets a stronger model make the final call.

That design is subagent routing on the Claude API. The Claude Cookbook's cost eval (August 9, 2026) tested it with Haiku subagents and Sonnet deciding. It was the cheapest interactive configuration, at about $0.019 per task, but it scored 9/10 in both trials, missed the same claim each time and used 120 requests per trial. Compressing the manual into a ruleset makes edge-case judgments difficult.

Sonnet at medium effort with an explicit cache breakpoint on the system block cost about $0.022 per task and scored 10/10. If the operator's bar is a perfect score, that configuration is the one to test first.